Priya maintains a web app and, over several weeks, has told Claude to warn her about various risky habits. She no longer remembers which warnings she set up and wants a single overview of them.

The hookify plugin, published in Anthropic's claude-plugins-official GitHub repository, lets people create custom hooks as lightweight markdown rule files that define patterns to watch for and messages to show on a match. It includes a helper command that shows every hookify rule configured in the project:

```
/hookify:list
```

The command is defined in the file `plugins/hookify/commands/list.md`, whose instruction to Claude is to "Show all configured hookify rules in the project." Priya runs it from inside her project to see the rules that exist there.